The `expires_at` field is how the Admin API reports when a Claude Developer API key expires. It appears on both List API Keys and Retrieve API Key, which lets you rotate keys ahead of their expiry. The same information is visible in the API keys table of the Claude Console. Separately, Anthropic sends the key's creator an email before expiration, provided the key lasts at least 3 days.